A developer working on a recipe-planning assistant attaches a memory store and a spreadsheet file to a session whose tools run on his own server. The request fails with a 400 and this text:

```text
Environment env_... is a self-hosted environment. `resources` are not supported with self-hosted environments.
```

He reads it as a ban on every attachment and prepares to strip out the memory store as well. The wording is broader than the rule. In Claude Managed Agents (beta), this message mentions `resources` in general and never says which type caused the rejection. Self-hosted environments, where your own worker runs the agent's tool calls, do support `memory_store` resources and reject `file` and `github_repository`. He should go through the session's resources himself, drop the `file` entry, and leave the memory store in place.